`run_in_terminal` on Claude Desktop's own `terminal` server is checked as a shell command by `hipaa-default`, Claude Code's mod for organizations under HIPAA. Whether a mod, a hook or a watch makes the call, it is read as the `Bash` line it types, from the folder in `cwd`, against the denies that a mod's own `Bash` call meets at that start. No allow counts, the sandbox's included. The call is refused where a deny covers the line, with the limits a rule has in `Bash`. `open_terminal_tab` is refused under a deny on the whole of `Bash`.